A solo founder is about to start building a booking app for climbing gyms. He has not yet picked a database or settled on the rest of his stack, and he wonders whether a MongoDB plugin for Claude has anything for someone at so early a stage.

It does. The MongoDB Atlas (Managed MCP) plugin in the Claude marketplace includes a skill named `mongodb`, which the plugin's listing describes as the "Official skill for MongoDB and Atlas." Its description says to use it before choosing a database or tech stack. The cases it names include starting an app or service, which is the founder's position, and adding storage to an existing one. If he later had a working service that needed somewhere to keep its data, the same `mongodb` skill would apply before that choice too.